# Comparison: The Two Subagent Sections of a Strategic Brief

The chief of staff agent, a Claude Agent SDK example in Anthropic's claude-cookbooks repository, has a custom slash command named `strategic-brief`. According to its description, the command exists to "Generate a comprehensive strategic brief by coordinating analysis from both financial and talent perspectives". Its definition is kept in `claude_agent_sdk/chief_of_staff_agent/.claude/commands/strategic-brief.md`.

Each perspective comes from a subagent, a helper agent that Claude is told to coordinate with. The command names two, `financial-analyst` and `recruiter`, and ties each to one section of the brief through the section's heading:

```markdown
## Financial Analysis (via financial-analyst)
## Talent Perspective (via recruiter)
```

Both sections list four topics, and the topics differ in subject.

| | Financial Analysis | Talent Perspective |
|---|---|---|
| Subagent | `financial-analyst` | `recruiter` |
| First topic | Cost or investment required | Team capabilities required |
| Second topic | ROI and payback period | Hiring implications |
| Third topic | Impact on runway and burn rate | Retention considerations |
| Fourth topic | Financial risks and mitigation | Competitive talent landscape |

The financial side deals with money. It asks what must be spent or invested, what the return on investment (ROI) is and how long the payback takes, and how runway and burn rate are affected. It also pairs the financial risks with ways to mitigate them.

The talent side deals with people. It asks which capabilities the team needs, what follows for hiring, and what has to be considered about retention. Its last topic turns to the competitive landscape for talent.